**Wasn't the April 2026 Claude Code desktop update just a new look, with the same app underneath?**

No. Anthropic said that, under the hood, the Claude Code desktop app was rebuilt for reliability and speed as part of the redesign released on April 14, 2026. One change users can see directly is streaming: the app now streams responses as Claude generates them. These internal changes shipped together with the visible ones, such as the session sidebar, the drag-and-drop panes, and the integrated terminal and file editor.